**The `error` field of a dream**

`error` explains why a dream failed. Dreams are asynchronous Claude API jobs, started with the beta endpoint `POST /v1/dreams`, that reorganize a memory store using past sessions. When `status` is `failed`, `error` is an object with a `type` code, such as `timeout` or `internal_error`, and a human-readable `message`. With any other status, the field is `null`.

```json
{
  "status": "failed",
  "error": {"type": "timeout", "message": "..."}
}
```

The excerpt omits the other fields and the message text.